Status codes 401, 403, and 404 from the beta Safety Cases API on Claude Platform mean that the Console Admin API key, set as `ANTHROPIC_ADMIN_KEY` for the test, can't list Safety Cases. Begin by checking that the whole key was sent. Next, create another Console Admin API key and repeat the list request. The second result is diagnostic: a 403 or 404 with the new key means the Safety Cases API isn't available to the organization.